One missing-path message among the memory commands starts directly with "The path" and skips the "Error:" prefix. Your application sends it when Claude tries to read something that is not stored, such as a `/memories/clients` folder that was never made. Replies for `str_replace`, `insert`, `delete` and `rename` do carry the prefix. The unprefixed wording is the recommended string for `view`, the read command of the Claude API memory tool.

```json
{
  "type": "tool_result",
  "tool_use_id": "toolu_01C4D5E6F7G8H9I0J1K2L3M4",
  "content": "The path /memories/clients does not exist. Please provide a valid path.",
  "is_error": true
}
```